**Keeping a secret to specific hosts**

When a vault secret should be substituted only on requests to named destinations, such as `api.example.com`, the environment variable credential uses the limited form and lists those destinations in `allowed_hosts`. The alternative, `"unrestricted"`, lets the value go to every host that the network policy of the session's Environment allows egress to. This choice is made in the `networking` object of an `environment_variable` credential, part of the Managed Agents vaults beta in the Claude API.

```json
{
  "networking": {
    "type": "limited",
    "allowed_hosts": ["api.example.com"]
  }
}
```